# Claude Team and Claude Enterprise compared for Claude Code

Anthropic's Claude Code product page lists two plans for organizations, Team and Enterprise. Claude Code is Anthropic's coding product, and Enterprise is built on top of Team: it contains everything in Team and adds five items.

| | Team | Enterprise |
|---|---|---|
| Claude Code for every seat | Yes | Yes |
| Self-serve seat management | Yes | Yes |
| Pooled API credits, up to $500 per month | Yes | Yes |
| Claude Security | Not listed | Yes |
| Usage and ROI analytics | Not listed | Yes |
| Role-based access | Not listed | Yes |
| Spend limits | Not listed | Yes |
| Custom data controls | Not listed | Yes |

**Price and size.** Team is listed at $20 per seat per month if billed annually, and it is for teams of 2 to 150. A seat is one member's place on the plan.

**Common ground.** Four entries are listed as available on both plans:

- Code Review
- Claude Code on web and mobile
- Claude Cowork
- Claude Design, Slides, and Docs

Because these four come with either plan, they do not separate Team from Enterprise. The listed difference lies in the five additions: Claude Security, usage and ROI (return on investment) analytics, role-based access, spend limits and custom data controls.

**Conditions.** Usage limits apply. The prices shown do not include applicable tax, and Anthropic states that price and plans are subject to change at its discretion.